Felipe administers servers from an Ubuntu desktop and wants one keyboard shortcut that calls up Claude no matter which window is in front. It works on his coworker's Linux machine, yet nothing happens on his.

The feature is the Quick Entry global hotkey in Claude Desktop for Linux, which is in beta. Quick Entry gives instant access to Claude from anywhere in the system, and the hotkey's behavior depends on which Linux display system is running. On X11 it works. On native Wayland it requires the desktop's GlobalShortcuts portal.

Felipe should first find out whether his session is X11 or native Wayland. If it is native Wayland, he should check whether his desktop provides the GlobalShortcuts portal, because the hotkey depends on it there.